**Worked example: recording a weekly status routine as a skill**

Priya assembles a project status update every Friday and wants Claude to learn the routine as a custom skill. She has the Max plan and uses Cowork in Claude for Mac, so she can record the task. Recording is also offered on Pro, Ultra, and Team, but not on Free or Enterprise, on Windows, or in chat.

She starts by closing her messaging app and some unrelated files, because the recording takes in everything on screen for the whole session, plus whatever she says. She will not type any passwords or secrets while it runs.

From her skills she clicks "Add" and selects "Record your screen." The composer's "+" button with "Record a skill" would have worked too. She clicks "Start recording" and leaves the microphone on. The microphone control could have muted it or switched inputs.

While working she says, "I skip the budget tab unless it's the last Friday of the month." Claude could not have learned that reason from the screen, and the same goes for her spoken explanation of how she picks between two chart styles. She finishes and clicks "Done." Clicking "Discard" would have thrown the recording away and created nothing.

Claude opens a Cowork task, reviews the recording, and shows a proposal card marked NEW. Priya expands Content, reads the skill, and clicks "Save" rather than "Dismiss." Had the recording overlapped one of her existing skills, the card would have named that skill and offered "Update" or "Dismiss."

The skill now sits in her skills list, where she can edit, share, or delete it like any other.